**PyPI per-file limit for `claude-agent-sdk`**

The `claude-agent-sdk` project, the PyPI home of the Claude Agent SDK for Python, has a per-file limit of 250 MiB. The limit was raised from the default 100 MiB in pypi/support#12263, and PyPI rejects any file above it. An oversized wheel does not block a release. The publish job leaves that wheel out, shows a warning on the run, and publishes the sdist (source distribution) and the other wheels, while the omitted wheel stays in the run's build artifacts. The release still fails if the sdist is over the limit or if every wheel is.